A new hire at a golf-course booking company copies an upload routine from a colleague's year-old notes. One line adds `files-api-2025-04-14` to the request, and she can't tell whether her Java service for uploading course guides needs it.

That string is the old beta header of the Claude Files API, from the period when the API was in beta. The API has since left beta. With the Claude Java SDK at version 2.56.0 or later, code calls `client.files()` and sends no beta header:

```java
FileMetadata meta = client.files().upload(
    FileUploadParams.builder()
        .file(Paths.get("/path/to/doc.pdf"))
        .build());
```

She checks the SDK version first, because header-free use needs 2.56.0 or later, and then drops the line. Leaving it in changes one response detail: requests that send `files-api-2025-04-14` get a file's expiry value back only when an expiry is set.